Downloading the same completed tile twice from the beta Access Transparency transparency log returns nothing new, since a hash tile or entry bundle never changes after it is full. A client of the Compliance API can read this from the response, which marks the content as private, gives a `max-age` of 604800 and declares it immutable. The exact header is `Cache-Control: private, max-age=604800, immutable`.